**I assumed I'd have to set up my Notion connection separately on my phone, in the browser and in Claude Code. Is that right?**

It isn't, provided you use a remote connector, the kind that links Claude to a tool through the web. Remote connectors work on every Claude surface: web, mobile, Cowork, Claude Desktop and Claude Code. You connect once, and the tool becomes available in all of those places with no further setup. That makes a remote connector the right pick whenever you want one tool reachable everywhere. Desktop extensions, which run locally, have a narrower reach of Claude Desktop and Claude Code only.